**Which `ant` subcommands deal with the work queue? Ours is a self-hosted Managed Agents setup.**

Two command groups in the Anthropic CLI (`ant`) cover it, with two actions each:

- `ant beta:worker poll` and `ant beta:worker run`
- `ant beta:environments:work stats` and `ant beta:environments:work stop`

Together they drive and monitor the work queue of a self-hosted Managed Agents environment. All four live under the `beta:` prefix, which means the CLI attaches the right `anthropic-beta` header for you. Before wiring one into a script, append `--help` to see the flags it accepts:

```sh
ant beta:worker poll --help
ant beta:environments:work stats --help
```